**OpenAlex connector: output profiles**

The OpenAlex connector for Claude, built on the OpenAlex scholarly index, can profile the research output of an institution, a funder or a topic in one call. The profile reports volume by year and by type, the open-access share, and the share of output in the top 10% most cited. It also gives the strongest fields and the top collaborating countries and institutions.